A structural design studio uses Claude Sonnet 5 for two very different jobs. One suggests a file name the moment someone saves a drawing, and any lag annoys people. The other is a rare, deep review of a complicated bridge calculation where cost hardly matters.

These jobs sit at opposite ends of the Claude API's effort parameter, which tunes intelligence against token spend. For the review, `max` gives absolute maximum capability with no constraints on token spending. It needs headroom in `max_tokens`, which limits thinking and response text together.

File naming fits `low`, which is reserved for short, scoped tasks and latency-sensitive workloads that aren't intelligence-sensitive. The studio shouldn't stretch `low` to everyday calculation questions, because on moderately complex tasks Claude Sonnet 5 carries some risk of under-thinking at that level.